**`forkSession: true` in the TypeScript Agent SDK**

`forkSession: true` is a `query()` option in the TypeScript Claude Agent SDK. Paired with `resume`, it creates a new session that begins with a copy of the resumed session's history. The fork's ID can be read from `session_id` on the init system message, the one whose `type` is `"system"` and whose `subtype` is `"init"`.

```typescript
import { query } from "@anthropic-ai/claude-agent-sdk";

const sessionId = "..."; // ID of the session to fork
let forkedId: string | undefined;

try {
  for await (const message of query({
    prompt: "Instead of JWT, outline how OAuth2 would work for the auth module",
    options: { resume: sessionId, forkSession: true, maxTurns: 5 }
  })) {
    if (message.type === "system" && message.subtype === "init") {
      forkedId = message.session_id;
    }
  }
} catch (error) {
  console.error(`Session ended with an error: ${error}`);
}
```